### No `budget` field in my `session.usage` event

*Some of my Claude Managed Agents sessions include `budget` in `session.usage` and some don't. Bug?*

That's expected. The event echoes the session's `budget` only when one is set, so treat the field as optional. A session with no spending cap has nothing to echo.

For spend reporting, rely on the other contents: the session's cumulative token totals and `list_cost`. The latter is an object of the form `{amount, currency}`, rounded to the nearest cent, so read its two members instead of expecting a bare number. When `budget` is present, remember that a budget's amount is expressed in cents, meaning `"500"` stands for $5.